Finance asked the developer of a procurement agent, which compares supplier quotes over many steps, for a list of ways to hold down what Claude's reasoning costs and for a note on which of them is a guarantee.

Claude Platform has five controls for spending on thinking, the reasoning before an answer:

1. **Effort:** a lower level makes Claude think less, and hard tasks can lose quality.
2. **Prompt caching:** earlier turns, thinking included, are billed at the cache read rate, which differs by model.
3. **Thinking block clearing:** blocks from earlier turns are removed, and that reasoning is lost.
4. **`max_tokens`:** it caps one request.
5. **Task budget:** it tells Claude how many tokens the agent loop has.

The hard limit is `max_tokens`, which bounds thinking and text together for each request. A task budget is a target, so it can't be promised to finance as a cap.